**Local paths in `claude plugin marketplace add`**

`claude plugin marketplace add` accepts a local path written as `./path`, `../path`, `/path`, or `~/path`. On Windows, the `.\`, `..\`, and `C:\` forms work too. What the path points to sets the source type: a directory gives a `directory` marketplace, and a `.json` file gives a `file` marketplace. Claude Code reads either one in place.

```bash
claude plugin marketplace add ./path
```